**Getting a blocked Claude Code teleport to go through**

When pulling a cloud session into the terminal with `claude --teleport` or `/teleport` stops at the stash step because a folder has replaced a git-tracked file or link, that folder has to be dealt with first. Either relocate it or commit the change, and then repeat the teleport. Claude Code left the checkout and index as they were when it refused. These steps resolve the error that starts with `Nothing was stashed` and describes a folder in place of a tracked file or link.